Hard limits on writing style, for example "one instruction per sentence, in 20 words or fewer," are applied closely by Claude Fable 5.2, and the outcome can be choppy prose. Rules like this are often left over from prompts for earlier models. Order matters when improving final reports: first strip out the style rules that are no longer needed, and only then add system prompt text on clear reporting, such as Anthropic's suggested "Communicating clearly" block.